The environment template for a theater rehearsal-notes service has two empty token paths, and the engineer on call isn't sure whether they take the same content. The company's federation rule, which lets its back end authenticate to the Claude API, was saved with no audience.

For Linked billing, a beta part of Claude Platform OAuth, that blank matters. The rule then expects `https://api.anthropic.com`, while the client assertion sent to `auth.claude.com` needs the app's **Expected audience** from the **Client authentication** tab. These usually differ, so the engineer gets one JWT per audience from the identity provider and stores them separately:

| JWT | File named by |
| --- | --- |
| Federation JWT, read by the SDK and CLI | `ANTHROPIC_IDENTITY_TOKEN_FILE` |
| Client assertion | `CLIENT_ASSERTION_FILE` |

Each variable holds the path of its own file, and each file holds the token for that destination.